The "Inventory" and "Requests" tabs in Organization settings > Plugins & skills (claude.ai/admin-settings/skills) show admins the scan result for each skill or plugin. The results come from skill and plugin scanning, the Claude Enterprise feature that checks third-party skills and plugins for malicious content on upload or edit and returns pass, warn, or fail.